A freelance event producer named Devon wants to pitch a conference package to a company he worked with two years ago. He remembers the company but not who approves spending there, and he has no address to write to. The details of his past clients sit in Attio, his CRM (customer relationship management system).

The Attio integration for Claude addresses this kind of lookup. According to the Attio listing in the Claude marketplace, the integration gives access to the entire Attio CRM directly from Claude. The listing names three uses that match Devon's problem: looking up contacts and companies, finding decision makers, and discovering email addresses.

Devon selects "Add to Claude" on the Attio listing. From Claude he can then look up the company, find its decision maker, and get an email address for his pitch.